Before approving a new tool, the operations lead at a cooking school wants to know how much of her ClickFunnels setup it would cover. The school publishes a recipe blog, runs a website, sells class bundles and relies on automated sequences, so a tool limited to funnels would leave most of the work untouched.

According to its listing in the Claude marketplace, the ClickFunnels connector for Claude works across every major area of ClickFunnels. The areas it names are funnels, contacts, courses, emails, store, forms, blogs, sites and workflows. The school's blog, site, store and workflows all appear among them, alongside the courses and emails that the staff handle each week.